**Q: My friend's Claude app shows cards that open Messages and Calendar on her iPhone. Mine just replies with text. What am I missing?**

Claude for iOS suggests these app actions automatically when it determines that they would help, showing a card or prompt in the conversation. If it isn't offering them, try three fixes. First, make sure you have the latest version of the Claude iOS app, which you can update from the App Store. Second, make your request more specific, for example "Remind me to call the dentist tomorrow at 2 PM." Third, restart Claude for iOS and try again. The integration is supported on all Claude plans, although Team and Enterprise members can't access the location tool at this time, and health features are a US-only beta for Pro, Max, and Ultra.